**Q: Our app isn't written in Python. As I read it, we'd have to port the commerce-agents packages instead of importing them. True? And what does the agent run on?**

True. In the `/scaffold-commerce-agent` interview (commerce-builder plugin, `anthropics/commerce-agents`), a Python project imports the packages and any other language ports them. The language defaults to the repo's.

A separate question covers where the agent runs (its own service, a router in an existing app, serverless, or a scheduled job) and on which path: the Messages API runtime, the Agent SDK, or Managed Agents. Skip it and the default is its own service on the Messages API runtime, using the reference's in-memory session store, with a TODO naming your app's own store.